# Questions and answers about the `oss-review` skill

**What is it?** It is the open source license compliance skill in the ip-legal plugin of Anthropic's claude-for-legal repository.

**Why might it stop before scanning?** It depends on a practice profile at `~/.claude/plugins/config/claude-for-legal/ip-legal/CLAUDE.md`. When the file is absent or has placeholders, the instruction is to stop and run `/ip-legal:cold-start-interview`. The profile supplies the OSS review owner (often engineering with legal sign-off), escalation routing for copyleft obligations, and the work-product header.

**Who decides which licenses are banned?** If the team has uploaded an OSS policy, that policy is the source of truth for which licenses are accepted, reviewed or banned.

**What can be reviewed?** One option is a dependency list: `package.json`, `requirements.txt`, `go.mod`, `Gemfile`, `Cargo.toml`, `pom.xml`, a lockfile, or an SBOM in SPDX or CycloneDX. Every entry is classified and obligations are rolled up. A single library is classified with its transitive dependencies if available. Outbound code is checked for embedded code (direct and transitive), for compatibility between the chosen license and every embedded license, and for correct LICENSE / NOTICE files.

**Are permissive licenses free of duties?** No. MIT, BSD-2-Clause, BSD-3-Clause, Apache-2.0, ISC, Zlib and Unlicense require attribution and preserved license text, and Apache-2.0 brings a patent grant and a NOTICE requirement. Dedications such as CC0, Unlicense and WTFPL typically carry none, but some are contested where dedication to the public domain is not recognized.

**Can a permissive package still be flagged?** Yes, if a transitive dependency is copyleft. Flags also go to dual-licensed packages, deprecated packages that may need a supported replacement, and recently relicensed ones such as Redis, MongoDB, Elastic and HashiCorp, whose pinned version needs checking.